An agent that only needs to read from a third-party service gains nothing from a key that can also write or delete, yet it could use those rights if it acted unexpectedly. Hiding the value behind a placeholder does not narrow them, because in Claude Managed Agents (beta) the agent is able to do whatever the key allows. Keep the permissions to what the agent needs before supplying the key as `secret_value` on an `environment_variable` vault credential.